**Questions and answers on the status of self-hosted workers in Claude Managed Agents**

A self-hosted worker is a process that you run to claim Managed Agents sessions from a queue and carry out their tool calls. Prebuilt versions exist for the `ant` CLI and for the Python, TypeScript and Go SDKs.

**Is there a model on which the prebuilt workers are out of beta?**
No. Every model gets them as a beta feature. Moving an agent from `claude-opus-4-8` to `claude-opus-5-6`, for example, leaves the status where it was.

**Do I lose the feature, or some models, on AWS?**
No. Claude Platform on AWS offers self-hosted workers through the Managed Agents API, just as the Claude API does. Each platform lists the API as beta and supports all models.

**My workers run the tool calls. Does that make the deployment eligible for zero data retention (ZDR)?**
Not by itself. The rule for Claude Managed Agents is that it is ineligible for ZDR. Self-hosted Managed Agents under Legacy ZDR is the only case carved out of that rule.

**What about HIPAA?**
Managed Agents has no HIPAA eligibility. The statement covers all of its sub-features, so self-hosted workers are ineligible too, and the Legacy ZDR exception has no HIPAA counterpart.

**Would one sandbox per session change either answer?**
No. In that pattern, a poller launches a fresh sandbox for each claimed session, which gives stronger isolation: a fresh filesystem, resource limits or per-session network controls. It is a choice about where sessions run. The ZDR and HIPAA status of Managed Agents stays the same for in-process workers and per-session sandboxes.